A product manager for a home repair app noticed that customers often preferred sending a photo of a broken part to describing it. She wondered whether an assistant connected to the parts catalog could accept those pictures or would be limited to typed messages. Anthropic answered this in its May 30, 2024 release of tool use for the Claude 3 models. Tool use enables Claude to interact with external tools and APIs, and Anthropic stated that tools also work with images: Claude can incorporate image inputs in live applications. Anthropic listed this among the features built in to help developers customize the end-user experience, alongside tool use with streaming and forced tool use. Her team could therefore plan for photos as inputs in the same application that gave Claude its catalog tool.